`run_gate_loop` is the notebook's Python function that drives a review in the Claude Cookbook fraud-review agent for Claude Managed Agents and MongoDB Atlas. The application opens the event stream, sends the queue of pending transactions, and runs the loop. Data-tool calls are serviced automatically from `HANDLERS`, the dict of host-side tool functions, and an `escalate` call pauses for a human. With `AUTO_APPROVE` set, for example in CI, the gate resolves deterministically and overrides the agent on the seeded structuring case. Without it, the reviewer is prompted inline.

```python
def run_gate_loop(stream, send, *, handlers, resolver) -> dict:
```